**Q: Got an `advisor_redacted_result` block full of unreadable data. Bug? Some setting I missed?**

It's expected. When Claude Sonnet 5.6 uses the advisor tool, which is in beta, the advisor model's advice is returned in encrypted form inside an `advisor_redacted_result` block. Your application can't read what the advisor said.

If you're migrating to Claude Sonnet 5.6 and have code that parses, logs, or scores the text of the advice, that code has no readable text to work with. A real advisor misconfiguration looks different: naming an advisor that Claude Sonnet 5.6 doesn't accept, such as Claude Opus 4.8 or Claude Sonnet 5.5, produces a 400 error.